**Troubleshooting: missing settings and failed checks in CMEK setup with AWS KMS**

This entry covers problems that come up while adding a customer-managed encryption key (CMEK) from AWS KMS to Claude Platform or Claude Enterprise.

*The Data retention page in the Claude Console has no **Encryption keys** area.* On Claude Platform, open the dropdown menu at the top of the page and select **Organization**.

*A workspace is selected, but **Encryption key** doesn't appear.* This happens in Claude Platform organizations with legacy zero data retention (Legacy ZDR). With the workspace selected, choose **Standard data retention**, which makes **Encryption key** show up. After you click **Save**, you also have to click **Accept** on the data retention terms.

*Clicking **Verify** on Claude Platform shows **Connection failed**.* The check of the key didn't pass, since a passing check displays **Connected**. One thing to inspect is the key policy in AWS. It has to contain the **Organization ID for the key policy** that the Add key dialog box displays, and verification fails if the `kms:EncryptionContext:anthropic:org_uuid` condition was dropped.

*Nothing has appeared yet after clicking **Add** on Claude Enterprise.* The check can run for up to 30 seconds. Success shows **Encryption key configured.**, and you then click **Done**.

*Claude Enterprise shows **The encryption key couldn’t be added.*** Find the cause and retry. The comparison between the key policy and the organization ID in the dialog box applies on Claude Enterprise as well as on Claude Platform.